Between 1 and 512 bytes is the allowed size of the login name on a Claude Tag Bundle credential that authenticates with a name and password. The password has a ceiling of 8,192 bytes. A 600-byte login name, an empty one, or a 9,000-byte password each leads the Claude Tag API (beta, Claude Enterprise organizations only) to return `400` without an error code. The credential type is `basic`, and the two fields are `username` and `password`.